**Compliance API chat endpoints and Claude Docs downloads**

The Compliance API's chat endpoints widened their coverage on October 8, 2026: they started returning chats from the unified Claude experience alongside the chats they already returned. This was a beta for Claude Enterprise organizations and worked with an existing Compliance Access Key. A second beta change shipped that day, giving the Compliance API the ability to download Claude Docs documents as Word files.